An application sometimes needs Claude to work with information that sits outside the model, such as a fact that was never part of its training. Reaching that outside information, and so going beyond what Claude learned while it was trained, is the job of tools. The feature is called tool use, and it is how Claude gets access to information from the outside world.